**The `<example>` block for marking quotations**

An `<example>` block in the system prompt addresses a summarizing habit of Claude Fable 5.1: it is more likely than Claude Fable 5 to reproduce passages of a document without marking them as quotations. One complete example is the recommended fix. It holds the user's request, a correct response, and an explanation of why that response is correct. The outline below shows the tags, and each placeholder needs full content:

```text
<example>
<user>[the user's request]</user>
<response>[a correct response]</response>
<rationale>[why the response is correct]</rationale>
</example>
```